A platform engineer at a publishing house scripts the connection between the company's own cloud bucket and the Claude workspace behind its copyediting tool. Each setup call fails, so she suspects the bucket itself.

When all of them fail, access and credentials are the place to look. Her calls are the Claude Admin API requests that set up External Storage, the registered bucket used for customer-owned storage with Enterprise Frontier Safeguards (EFS, in beta). Three conditions make these requests return an error:

1. The organization does not yet have access to Enterprise Frontier Safeguards.
2. The request omits the beta header.
3. The request uses an access token that lacks the `org:admin` scope.

She confirms EFS access, makes sure the script sends the beta header on every setup request, and checks that her access token has `org:admin`.